Rori and Tari, the student math tutor and teacher support tool that Rising Academies developed with Claude, both run on WhatsApp. The choice lets people on basic smartphones use the tools without downloads or banking access. Product Manager Owen Henkel explained that "WhatsApp is the main communication platform in Sub-Saharan Africa." He added: "Many phone users can't access app stores without credit cards or formal banking."